If you scroll through a Claude Code conversation in fullscreen mode and find empty areas in place of messages, turn off virtual scrolling so that the whole transcript gets rendered, message by message. The switch for this is the environment variable `CLAUDE_CODE_DISABLE_VIRTUAL_SCROLL`, set to `1`. Placing it under the `env` key of `~/.claude/settings.json` applies it each time `claude` runs:

```json
{
  "env": {
    "CLAUDE_CODE_DISABLE_VIRTUAL_SCROLL": "1"
  }
}
```